Kenji, a graduate student, is about to bring his Claude Code assistant into his lab's group text. He wants labmates to call on it by name, and he doesn't want it to matter whether they type a capital letter.

The iMessage plugin for Claude Code (anthropics/claude-plugins-official) reads `mentionPatterns` from `~/.claude/channels/imessage/access.json`. This key is an array of case-insensitive regexes that count as a mention:

```jsonc
"mentionPatterns": ["^claude\\b", "@assistant"],
```

The first pattern matches a message starting with the word "claude" in any capitalization, and the second matches "@assistant" in the text. Patterns are required for any group that uses `requireMention`, the per-group setting that makes the assistant respond only on a match, since iMessage has no structured mentions. Kenji should set at least one pattern before opting the group in, or no message will ever match.